**Defining a database table to mirror Claude Enterprise group memberships. Which columns does the API give me?**

The Admin API describes each membership with five fields: `type`, whose value is `rbac_group_member`, plus `rbac_group_id`, `user_id`, `email` and `created_at`. A record looks like this:

```json
{
  "type": "rbac_group_member",
  "rbac_group_id": "rbac_group_01UvWxYzAbCdEfGhIjKlMn",
  "user_id": "user_01AbCdEfGhIjKlMnOpQrSt",
  "email": "jane@example.com",
  "created_at": "2026-04-07T12:30:00Z"
}
```

Two endpoints return this shape, so one parser covers both. Adding a member with `POST /v1/organizations/rbac_groups/{rbac_group_id}/members` (scope `write:rbac_groups`) responds with a single object. Listing with `GET` on the same path (scope `read:rbac_groups`) returns them in a `data` array, oldest first, and includes only current members of your enterprise's organizations.